Tidio's dynamic routing system automatically chooses where the company accesses Claude, selecting between the native Anthropic API and Google Cloud's Vertex AI. The selection is based on performance metrics from the past 30 minutes. Tidio, which makes the Claude-powered Lyro customer service agent, engineered the system to address API capacity challenges, according to Anthropic's customer story.